**Where did MCP's Working Groups and Interest Groups come from?**

*I always assumed SEP-1302 invented these two kinds of groups. Right?*

Not quite. The idea of "Working Groups" and "Interest Groups" in the Model Context Protocol community first appeared in an earlier proposal, SEP-994, which introduced them as sub-communities for discussion and collaboration. SEP-1302, an MCP proposal created on 2025-08-05, came afterward and gave the two terms formal definitions. It set out four things: what the groups are meant to achieve, how a group can be created, how it is governed, and how it can be retired. SEP-1302 now has Final status and is kept as a historical record of the accepted design.